Claude Platform on AWS doesn't let you delete an Enterprise Frontier Safeguards (EFS, in beta) Amazon S3 storage destination once a workspace has used it. It therefore keeps showing as **Draining**, the status of a bucket that a workspace used before and none uses now. Plan to keep the bucket and Anthropic's access to it. More generally, if you can't delete a **Draining** destination, talk to your Anthropic account team before you remove that access.